**Telling billing failures apart from other errors**

Late one Friday, Ravi's document-summary service started failing, and he spent an hour debugging his prompt code before suspecting a billing cause. He wants money-related failures routed to the finance contact with a clear label.

Version 1.10.0 of the Anthropic TypeScript SDK, released on 2026-11-17, added several codes for that routing: the `contract_spend_limit_reached` error code on messages, the `user_profile_billing_not_authorized` error code, and error codes for linked billing refusals. Since version 1.5.0 (2026-11-04), `APIError` has had an `errorCode` property, which gives his handler a field to compare against these codes.

The 1.10.0 release also added support for the `billing_policy` request parameter. That support is beta, which Ravi should weigh before using the parameter in his production service.